**Why follow-up questions skip the first model**

Pharmacology students use a flashcard chat that requests `claude-opus-5-5`. Reading logs, the developer finds that after one refused question was answered by another model, the next several replies in that chat came from the other model as well.

This is sticky routing, part of server-side fallback, the Messages API beta that reruns a refused request on a fallback model in the same call. For about 1 hour after a fallback, later requests in that conversation can go straight to the fallback model. The purpose is to skip an attempt that is likely to be declined.

To continue the conversation, the app sends the assistant turn back with its `fallback` block in place and keeps both `fallbacks` and the `server-side-fallback-2026-07-01` beta on later requests. The response's `model` field shows which model answered.